`thinking_tokens` sits at `usage.output_tokens_details.thinking_tokens` in a Claude API response and reports how much of `usage.output_tokens` was spent on thinking, Claude's reasoning before its answer. It is a portion of that total and is not added on top of it. Here 163 of the 505 output tokens went to thinking:

```json
{
  "usage": {
    "input_tokens": 64,
    "output_tokens": 505,
    "output_tokens_details": {
      "thinking_tokens": 163
    }
  }
}
```

On a streamed response, `output_tokens_details` is delivered only in the final `message_delta` event.